At two in the morning, an on-call engineer named Leila sees authentication errors around her team's self-hosted Claude Code setup. One possibility is that a colleague cut off a key or token earlier in the day. The Claude Compliance API lets her check:

```
GET /v1/compliance/activities?activity_types[]=claude_code_credential_revoked
```

`claude_code_credential_revoked` records the revocation of a Claude Code credential. Four kinds are covered by this one activity type: a runner pool key, an agent proxy key, a runner token and a session token. Leila therefore needs a single filter rather than one for each kind. She cannot match the record against the secret value in her configuration, though, because the credential itself is never recorded.